AWS takes care of the AWS Marketplace subscription on your behalf, and it needs a few minutes during which you should keep the page open until the automatic redirect happens. That wait, marked by the **Sign-up in progress** banner, follows your agreement to the AWS Customer Agreement, the AWS Privacy Notice, and Anthropic's End User License Agreement and your click on **Continue**. The whole flow begins with **Sign up** on the AWS Console service page for Claude Platform on AWS.